"Add feature" rather than "Added feature" is the example given for commit messages in Anthropic's computer use quickstart, which are written in present tense. A message should also describe the change clearly and mention an issue number when one applies. Signing is mandatory for every commit and is done with the `-S` flag:

```bash
git commit -S
```

These rules are the commit guidelines in the Computer Use Demo's `CONTRIBUTING.md`, part of `anthropics/claude-quickstarts`.